**Q: I only want Claude's explanations to use fewer tokens. If I reduce effort, its tool usage stays the same, right?**

It won't stay the same. The effort parameter in the Claude API covers all tokens in the response, and that includes tool calls and their function arguments alongside text and explanations. At a lower level, expect Claude to call tools less often and to write those calls more tersely. An agent on Claude Opus 5.6 moved from `medium` to `low` through `output_config.effort` is therefore affected in how it uses its tools, not just in what it writes. Test the lower level on your own tasks, including the tool-calling steps, and keep it where quality holds.